**We just spun up a new workspace and I want it on the workspace list of an OpenTelemetry destination we already registered with the Claude API. Can I do that without resending the full list?**

You can, with the beta endpoint Add a Telemetry Destination Workspace. It puts one workspace on a destination's workspace list, and both the destination and the workspace are named in the path:

```
POST /v1/organizations/telemetry_destinations/{destination_id}/workspaces/{workspace_id}
```

Each call adds a single workspace. Workspace lists belong to `include` and `exclude` destinations, and a list can hold no more than 1,000 workspaces. Replacing the whole list through an update to the destination is the alternative, but for one new workspace this POST request does the job.